As the first step of its flow-down test, the `vendor-ai-review` skill in Anthropic's claude-for-legal repository has Claude search a vendor contract for language that extends the vendor's commitments to the providers it relies on. The skill names five phrases to look for:

- "subprocessor obligations no less protective than"
- "flow-down of data commitments"
- "back-to-back terms"
- "Provider shall ensure that its subprocessors are bound by"
- "equivalent obligations"